Max is the highest effort level in Claude Code, signaling that the model should use as many resources as it needs. It consumes enough resources that Claude Code makes it session-only, so it cannot be left on by accident. There is one exception: max is not limited to a single session when it is set through the `CLAUDE_CODE_EFFORT_LEVEL` environment variable.

```bash
export CLAUDE_CODE_EFFORT_LEVEL=max
```